# Code Review: TypeScript Routing Helpers for Claude Sonnet 4.6

A pull request adds two application helpers, one that picks the model ID per platform and one that picks the output ceiling.

```typescript
function modelId(platform: string): string {
  if (platform === "bedrock" || platform === "claude-platform-on-aws") {
    return "global.anthropic.claude-sonnet-4-6";
  }
  return "claude-sonnet-4-6";
}

function outputCeiling(): string {
  return "300K";
}
```

**Comment on `modelId`.** The condition groups two different platforms. The prefixed, Bedrock-style ID belongs only to Amazon Bedrock, where Claude Sonnet 4.6 runs on the `bedrock-runtime` endpoint through the InvokeModel and Converse APIs. Claude Platform on AWS uses plain `claude-sonnet-4-6`, as do the Claude API, Microsoft Foundry, and Claude Models on Google Cloud in both its Google managed and Anthropic managed forms.

**Comment on `outputCeiling`.** The 300K figure is conditional. It is a beta limit that applies on the Message Batches API when the request carries the `output-300k-2026-03-24` beta header. A synchronous Messages API call to Claude Sonnet 4.6 is limited to 128K output tokens.

**Suggested revision:**

```typescript
function modelId(platform: string): string {
  return platform === "bedrock"
    ? "global.anthropic.claude-sonnet-4-6"
    : "claude-sonnet-4-6";
}

function outputCeiling(isBatch: boolean, betas: string[]): string {
  return isBatch && betas.includes("output-300k-2026-03-24")
    ? "300K"
    : "128K";
}
```

**Follow-up.** If `outputCeiling` is later reused for other models, add a model check. Besides Claude Sonnet 4.6, the models that support 300K batch output with this header are Claude Opus 4.6, Opus 4.7, Opus 4.8, Opus 5, Opus 5.5, Sonnet 5, Sonnet 5.5 and Haiku 5.5.